`isSynthetic` and `client_composed` are the two flags an application sets in the TypeScript Agent SDK when it sends text the user didn't write, such as a fetched page or another agent's output. The text goes in its own message, with `isSynthetic` set to `true` and the provenance field `origin` left unset. Setting `client_composed` to `true` as well keeps text that starts with `/` from running as a command.

```typescript
// Flags on the message; origin stays unset
{ isSynthetic: true, client_composed: true }
```